**How positions are counted in the 20-block lookback window**

The 20-block lookback window limits how far back the Claude API looks for an earlier prompt cache entry. When a single turn appends more than 20 positions, the lookback can miss the previous entry. Positions and blocks are not always one to one: a run of consecutive `tool_use` blocks collapses to one position, and a run of `tool_result` blocks collapses to one as well. For turns that exceed 20 positions, use explicit `cache_control` breakpoints, because automatic caching (the top-level `cache_control` field) is the wrong tool there.